**A bandwidth filter that drops blank blocks**

Beekeepers use a hive-log app in fields with weak signal, so its developer wrote a filter that strips any content block with no text before syncing a chat. The synced copy later becomes the history sent to Claude Sonnet 5.6, and some follow-up questions now fail with a 400 error.

The filter is removing empty thinking blocks. When a Messages API request returns a thinking block, the API checks that the system prompt, tools, and messages ahead of it haven't changed. Leaving an empty thinking block out of the history can fail that check, and Claude Sonnet 5.6 answers a failed check by default with the "bound to a different conversation" 400 error. Claude Sonnet 5.5 might accept the same request.

The fix is to exempt `thinking` blocks from the filter and keep them in the history even when they're empty.